**`statuses[]` on Bedrock List Sessions**

`statuses[]` is an optional array query parameter of the beta List Sessions endpoint for Managed Agents on Amazon Bedrock (`GET /anthropic/v1/sessions`). It filters sessions by status and accepts four values: `rescheduling`, `running`, `idle` and `terminated`. Repeating the parameter matches sessions in any of the statuses given. The request below returns sessions that are either running or idle.

```http
GET /anthropic/v1/sessions?statuses[]=running&statuses[]=idle
```